A skills-directory plugin in Claude Code is a personal or project skill folder to which you add a manifest:

```text
~/.claude/skills/<name>/.claude-plugin/plugin.json
```

Claude Code can then load the folder as a plugin named `<name>@skills-dir`, with its own agents, hooks and MCP servers. Two conditions apply. In a project's `.claude/skills/`, you must first accept the workspace trust dialog. In either location, your administrator must not have blocked skills-directory plugins.